**My RPG Maker project has grown for a long time and I'm sure there are mistakes hiding in it. Which Living World Kit Lite command looks for them, and will it just hand me a list of errors?**

Use `/bug-hunt`, one of the five slash commands in oasis-b's Living World Kit Lite for RPG Maker plugin for Claude. It goes further than listing errors: besides finding bugs in the RPG Maker project, it explains how to fix each one in the editor. The listing describes the plugin as read only, so the corrections are yours to make in RPG Maker, following those explanations. The plugin is meant for MV and MZ projects.